Priya maintains the backend of a language-learning app that runs on Anthropic's small model. She has heard that a newer small model is out and needs to know which one it is and what exact string to put in her requests.

The model is Claude Haiku 5.5, and its API model ID is `claude-haiku-5-5`. Anthropic announced it as its new small model and describes it as "cheaper, faster, and more capable than any small model we've shipped before." That comparison is Anthropic's own and is made against the small models the company had released earlier.

To use it, Priya sets the model in her Messages API request to `claude-haiku-5-5`. Anthropic also warns that code written for Claude Haiku 4.5 can break on Claude Haiku 5.5, so she tests her existing integration before switching her users over.